# Handover Memo: Taking Over the Claude Opus 5.6 Upgrade

You are inheriting our move from Claude Opus 5.5 to Claude Opus 5.6 (`claude-opus-5-6`), a model built for long-running agentic coding and knowledge work. Our thinking, effort and tool choice settings are accepted as they stand. If a deployment runs on a cloud platform, look up that platform's model ID and setup before anything else.

Claude can list likely breakage without touching the code:

```text
/claude-api list what breaks moving to claude-opus-5-6. Don’t edit code.
```

Settle data retention early. Claude Opus 5.6 requires 30-day retention unless the organization is eligible to use it with zero data retention (ZDR), a condition that Claude Opus 5.5 doesn't impose. A request that misses the requirement gets a 400 error on the Claude API. On Claude Models on Google Cloud (Google managed) it gets a 403 error until data sharing is on. Anyone on Legacy ZDR or a cloud platform should find out whether retention has to be turned on before switching.

Then split the work in two. Most breaking changes show up as API errors. Behavior differences can affect us with no error at all, and they span effort, thinking summaries, model switches, accounts, compaction (beta), context editing (beta), tool calls and working style.

Working style responds to prompts, which belong in new conversations so that earlier turns stay unedited. With search or document tools, Claude Opus 5.6 might read more than needed, so tell it to stay focused if costs climb. It writes more concisely and is in rare cases too terse for detailed work such as legal review, so ask for full detail there. In agentic coding it might call tools before stating a plan, so request progress updates when users need the plan first.